**An extra form field or an oversized zip stops the marketplace check**

Adding a second form field, say a label beside the zip, turns a marketplace check into a `400`. The same status follows from a body that is not `multipart/form-data`, or from an `archive` part that is absent, repeated, or not sent as a file part with a file name. A 40 MB zip gets `413`, since the limit is 32 MB for both the part and the declared body length; trim it or validate the repository by URL. The endpoint is `POST /v1/organizations/plugin_marketplaces/validate_archive` in the Claude Enterprise Plugins API.